Devon, a backend engineer at a game studio, wrote a quick script to update his organization's default Claude Code settings. He checked the URL three times, yet every request came back `404`, as if the address did not exist.

On `POST /v1/organizations/claude_code/managed_settings/rbac_group_default`, a `404` has two documented causes tied to the beta. The first is a missing beta header. Every request must include this line:

```bash
-H 'anthropic-beta: ce-claude-code-managed-settings-2026-10-06'
```

The second cause is an organization that is not enabled for this beta, which gets `404` as well. Devon should add the header first. If the `404` persists, the next thing to confirm is whether the studio is enabled for the beta. The endpoint belongs to the Claude Code Managed Settings API, which is in beta and available only to Claude Enterprise organizations, and it accepts an organization-level Admin API key with the `write:claude_code_managed_settings` scope.